Falling back to a run's events and threads is the right move whenever a Claude Managed Agents (beta) agent cannot give a usable copy of its plan. Some obstacles concern timing: nothing has run so far, or a run has yet to close. An archived session is another, as is an agent that has lost the text. A printout also counts as unusable if its phase names disagree with the run's `workflow_run.created` event. Report plainly that the plan, the run's dynamic workflow, was not obtained.